**Code review: a toolset entry that enables everything**

A pull request for an agent that checks a staging site for front-end errors adds the browser use tool to the `tools` array of a Messages API request:

```json
{
  "type": "browser_toolset_20260801",
  "configs": {
    "read_console": { "enabled": true },
    "read_network": { "enabled": true },
    "javascript_exec": { "enabled": true },
    "file_upload": { "enabled": true }
  }
}
```

**Overall.** The syntax is right. These are exactly the four members that are off by default and reach Claude only once enabled. Two of them have no job in this agent.

**`read_console`, `read_network`: keep.** The first reports log, warning, and error lines. The second reports requests with method, URL, status, MIME type, and timing. Our executor, the code that runs the browser, must return one line per entry and only what the tab accumulated since the last read, so the handlers shouldn't resend old entries.

**`javascript_exec`: remove.** It runs `text` as JavaScript in the page context and returns the last expression's value as text. It should stay disabled unless it is needed, and nothing in this task runs scripts.

**`file_upload`: remove.** It sets the files on a referenced file-input element from `paths` on the executor's filesystem, from `document_ids` that the application staged, or from both, with at least one required. The agent uploads nothing.

Requested version:

```json
{
  "type": "browser_toolset_20260801",
  "configs": {
    "read_console": { "enabled": true },
    "read_network": { "enabled": true }
  }
}
```

Omitted members keep their defaults. A disabled member could still be named in a call, so the executor has to answer such a call with an error result.